The Retrieval Augmented Generation (RAG) cookbook is a folder in Anthropic's claude-cookbooks GitHub repository, located at `capabilities/retrieval_augmented_generation`. It teaches how to enhance Claude's capabilities with domain-specific knowledge using RAG. The folder has three parts: `guide.ipynb`, the main tutorial notebook; `data/`, which holds data files for examples and testing; and `evaluation/`, which holds evaluation scripts that use Promptfoo. Instructions for running those scripts are in `evaluation/README.md`.